Sana wanted Claude quiet in a budget channel shared across three workspaces of her company's Slack Enterprise Grid. She turned off the channel's enable switch, added its name to the blocked channel patterns, and assumed the job was done.

In a channel shared across Grid workspaces, neither a workspace's or channel's enable switch nor a blocked channel pattern can be relied on to stop Claude Tag for everyone. Three controls are meant for this:

- Restrict who can use Claude, which checks each sender's Claude account or role, whichever workspace they post from.
- Run `/remove @Claude` in the channel. A member can add Claude back.
- Turn off the enable switch at the top of the **General** tab under **Claude's access > Channels > Slack**. New mentions go unanswered, though joined threads and routines can keep running. It also stops Claude in other channels, except in workspaces and channels whose own switch is on.